**Q: If I run the earnings-preview skill from Anthropic's financial-services repository, what do I actually get back at the end?**

The skill's final step specifies a one-page earnings preview with six parts:

- The company, quarter and earnings date
- A consensus estimates table, showing analysts' collective expectations
- Key metrics to watch, ranked by importance
- A bull/base/bear scenario table covering optimistic, central and pessimistic cases
- A catalyst checklist of what will determine the stock's reaction
- A trading setup, covering recent stock performance and the implied move from options, which indicates what the market expects

According to the README of `anthropics/financial-services`, every output from the repository's agents is staged for human sign-off, and nothing in the repository constitutes investment advice.